A ticketing company runs services in several languages. One developer prototyped an experimental Claude feature in Python, and teammates working in Go, Java and PHP ask where the equivalent calls live in their clients.

The Claude client SDKs expose a beta namespace, the entry point for calling the Claude API with beta (experimental) features enabled. Its spelling follows the language:

| SDK language | Beta namespace |
| --- | --- |
| General form, including Python | `client.beta` |
| C#, Go | `client.Beta` |
| Java, Rust | `client.beta()` |
| PHP | `$client->beta` |

The Go team therefore capitalizes the name as `client.Beta`. The Java team calls it as a method, `client.beta()`, and the PHP team reaches it with `$client->beta`. If the company later adds a Rust service, it uses the same form as Java, and a C# service matches Go.